**Seeing what an organization's members use in Claude**

A person who manages a Claude organization has two separate tools for oversight, depending on the question. To view usage across all members on a Team or Enterprise plan, they turn to usage analytics. To export a record of Claude Cowork activity, they use monitoring. An individual who only wants their own numbers in the unified Claude experience, the single conversation shared by chat and Cowork, goes to **Settings > Usage** instead.